Anthropic's Compliance API includes Get effective organization settings (`GET /v1/compliance/organizations/{org_uuid}/settings`), an endpoint built for checking enforced controls against a documented baseline. Each call covers one linked organization, meaning an organization under your parent organization. A compliance reviewer can use it to verify retention windows, content redaction, single sign-on enforcement, the IP allowlist, and session-duration controls. The reviewer authenticates with a Compliance Access Key that carries `read:compliance_org_data` and does not need administrator Console access.